**Should I leave web search and web fetch on for every Claude Managed Agents agent, just in case they come in handy?**

Switch them off unless the job needs the web. Set `enabled: false` for `web_search` and `web_fetch` on their `configs` entries in the agent toolset.

When a job does call for web access, name the sites in two places. The first is `allowed_hosts`, the environment's hostname allowlist, which applies to these tools under `limited` networking. The second is the tool's own `allowed_domains`. If your aim is to shut certain sites out, you can set the tool's `blocked_domains` instead. Keep in mind that whatever goes into `allowed_hosts` also becomes reachable from the sandbox container.